**Finding a restaurant and filling a cart from Claude**

Choosing a meal for delivery involves finding a place to order from, checking what it serves and collecting items into a cart. One Claude marketplace listing says all three steps can happen in Claude: restaurants near the user are discovered according to taste, menus come with up-to-date pricing and ratings, and the cart is built "in seconds." These claims describe the Zomato MCP server, which connects Claude to Zomato's online food ordering and delivery service.